An architecture firm drafts long building specifications with Claude and is deciding which cloud to run the tool on. Specifications often outgrow a single response, so the lead engineer wants to be sure that a cut-off document can be continued wherever the tool lands.

Resumable Messages, which continue a paused response using a resumption token, are offered in beta on the Claude API, Claude Platform on AWS, Claude Models on Google Cloud (Anthropic managed and Google managed alike), Microsoft Foundry and Amazon Bedrock.

Bedrock carries two limits. The feature is not available in AWS GovCloud, either on Amazon Bedrock or on Amazon Bedrock (bedrock-runtime). On bedrock-runtime it works only through InvokeModel, so the firm's prototype, which calls Converse, would need to switch to InvokeModel. On any cloud platform, requests use that platform's own credentials, and the beta header value is `resumption-2026-10-08`.